When should a worker give up on a job? At a garden-center chain, a background worker copies planting guides made in Claude chats to the store intranet, and it re-queues every failure indefinitely.

The worker is getting 404s from the Claude Compliance API on `claude_gen_file_...` IDs (tool-generated files) and `claude_artifact_version_...` IDs. The decision comes from the chat the ID originated in, which Get chat messages looks up. If that chat has `deleted_at` populated, or a `claude_chat_deleted` activity in the Activity Feed names it, the content is gone and the ID should leave the queue.

If the chat lookup itself returns 404, apply the chat-not-found fix: confirm the chat ID against a recent `claude_chat_created` or `claude_chat_viewed` activity. Waiting for `claude_chat_deleted` won't always work, because a deletion by the organization's retention policy records none.